Workload shape, meaning where the wait sits in a Claude API application, determines which latency levers (changes that can shorten the wait) are worth considering. A long prompt read again on every call points to prompt caching, while independent subtasks run one after another point to subagents side by side. Most levers will not earn a place on any given workload, so a short list with a reason for each entry beats a complete one. The user's own interest is also reason enough to add a lever or leave one off.